**Do you need to resend a failed peek reply?**

After a delivery failure in the peek panel of Claude Code's research-preview agent view, whether to resend depends on the error text, which tells you if the message was kept. A Bash command starting with `!`, or anything starting with `/`, always needs resending, because those are never kept; so does any other message the error reports as unsaved. A message that was kept becomes the session's next prompt when you next restart the session, and is called a saved reply.